Aisha, a product manager, has been asked to collect everything needed to get her company's alert-triage tool approved for customers. The tool runs on Claude, serves defensive security teams, and never lets them direct the model or see its raw output. In Anthropic's Cyber Verification Program (CVP), that makes it a constrained product, which is accepted for Defense Access with data retention on.

Her application needs a description of what the product does, who uses it, and how customers interact with it. It also needs links to the product; supporting materials are optional. Finally, it needs a security contact and the name and title of the company officer who signs off. Once the company is approved for a CVP tier, an Owner or Primary Owner (Claude accounts) or an Admin (Claude Console accounts) submits it in the Verification Portal, and it can't be edited or withdrawn afterward.